To open a new job from Claude or look one up, a recruiter has `create_job` and `get_job`. Checking on a match between a candidate and a role relies on `get_match`, and the match stages come from `list_match_stages`. These four job and matching tools are part of the Manatal plugin listed in the Claude marketplace.